A podcast analytics dashboard has Claude write Python that calls the company's episode-stats tool many times. Sometimes Claude packs all the work into one long chunk that gets cut off. The developer, who uses `code_execution_20260120`, is drafting a prompt paragraph to warn about time.

A newer version of the Claude API code execution tool carries that warning already. In programmatic tool calling, where sandboxed code calls the request's other tools, each Python cell has a 90-second wall-clock limit. The tool description of `code_execution_20260521` tells Claude about the limit so it can budget long-running cells. The runtime is the same as `code_execution_20260120`, and the description is what differs. In Python, the change is one string:

```python
tools=[{"type": "code_execution_20260521", "name": "code_execution"}]
```

This applies to models that have programmatic tool calling, which excludes Claude Haiku 4.5.